A telehealth startup's front-end engineer asked for high-definition video in a browser call, yet every stream still looked soft and stayed at 360p. The Video SDK web troubleshooting guide in the Zoom plugin, part of the anthropics/knowledge-work-plugins repository, covers this case: quality stuck at 360p despite passing `{ hd: true }`. It names three possible causes. SharedArrayBuffer may be unavailable, the browser may not support HD, or network conditions may be holding quality down.

The pattern the guide recommends is to ask the stream whether HD is supported, request it only when the answer is true, and otherwise start ordinary video:

```javascript
if (stream.isSupportHDVideo()) {
  await stream.startVideo({ hd: true });
} else {
  console.warn('HD not supported');
  await stream.startVideo();
}
```